**What ends up in the file that Claude Code's /init creates, and can I steer it?**

*Our repo is big, and I care much more about some parts of it than others.*

The `/init` command in Claude Code scans your codebase and generates CLAUDE.md, a file that is included as context in future conversations. The generated file contains build commands, coding guidelines, and project-specific patterns that Claude should follow when it works on your code.

You can steer it. When you run `/init`, add special directions naming the areas you want Claude to focus on. For a large repository, use those directions to point Claude at the parts that matter most to you.